**Decision guide: which part of a Go program handles each Managed Agents job?**

Programs that give a Claude Managed Agents session custom tools, meaning tools that run in your own process, can use the Go SDK's session tool runner (`client.Beta.Sessions.Events.NewToolRunner`, beta). The runner covers only some of the work, so it runs beside an event loop that you write. This table assigns each job.

| Job | Owner |
|---|---|
| Run an allowed custom tool call | Runner |
| Send that call's result | Runner |
| Reconnect the runner's connection | Runner |
| Allow or deny a paused call | Your loop |
| Show the agent's messages | Your loop |
| Send the `user.message` | Your loop |

A paused call is one whose `EvaluatedPermission` equals `anthropic.BetaManagedAgentsAgentEvaluatedPermissionAsk`. Your loop keeps the branch that answers it by sending an `OfUserToolConfirmation` event with an allow or deny result. The branch stops there: executing the custom tool is left to the runner.

Two situations also fall to your loop. After it reconnects, it must look through the listed history for an `ask` call that has neither a confirmation nor a result, and answer that call the same way as a live one. When a `BetaManagedAgentsSessionStatusIdleEvent` arrives with `StopReason.Type` equal to `"requires_action"`, the session is waiting on you, so the loop keeps streaming. Any other idle stop reason ends it.

One condition applies before choosing the runner at all: use the latest Go SDK. An older runner can run a call that was denied.